Loading a skill normally costs a commerce agent one model turn, and that turn can be avoided when the needed skill is predictable in advance. The page a user arrived from is one example of an existing signal that reveals it. Under that condition, Anthropic's September 2, 2026 commerce agents guide recommends injecting the skill from the harness ahead of the first model call.